On Google Cloud and on Microsoft Foundry, a newer model is something you add by hand. A self-hosted Claude Managed Agents server that calls Claude Models on Google Cloud (Google managed), provider value `vertex`, or Microsoft Foundry, provider value `foundry`, needs a settings change and then a restart to use a model that postdates its release. This differs from `anthropic` and `bedrock`, which usually need nothing. The setting that takes the model is `model_id_overrides`.